The retry helper at an e-bike rental company treats every failed attempt to save one of Claude's secrets as bad input and gives up. A few failures carry statuses that the helper never expected.

In the Claude Tag API (beta; Claude Enterprise organizations only), those stored secrets are a Bundle's credentials, and requests that change them can produce credential errors. Status `400` is the rule, with three exceptions:

| Error code | Status |
|---|---|
| `credential_already_exists` | `409` |
| `credential_host_in_use` | `409` |
| `create_outcome_unknown` | `503` |

Because two codes share `409`, the helper should read `error.details.error_code` to tell them apart. The first means that another credential has the same hosts and path prefixes; the second means that a read-only credential covers one of the hosts. For the `503`, the API couldn't confirm that the credential was added, and resending the request adds no duplicate.